**Review of a draft renewal briefing for Claude Enterprise**

An IT manager drafted a briefing for an organization whose usage-based Claude Enterprise plan shows **Chat** and **Chat + Claude Code** seats under **Organization settings > Members**. A reviewer checked four statements.

> "We can keep our two seat types as long as we keep renewing."

Incorrect. The Chat and Chat + Claude Code seats, along with their pricing, last until the next contract renewal. The organization can't continue with that billing model beyond it.

> "At renewal we must pick which users get Claude Code."

No such selection is needed for access. The plan moves automatically to a single seat model at renewal, and all users land on the all-inclusive Enterprise seat. That seat is priced per user per month and comes with Claude Code access.

> "Enterprise bought through Sales has more features and a different seat price than Enterprise bought online."

This needs correcting. Sales-assisted plans (purchased through Anthropic's Sales team) and self-serve plans (purchased online) carry the same features at the same seat pricing. Their differences lie in purchasing, payment, and plan management.

> "The online purchase and the Sales team are the only places to get Enterprise."

The list is missing an entry. Organizations can also obtain Claude Enterprise through the AWS Marketplace.

The reviewer asked for the first two statements to be merged into one sentence: current seats and prices hold until renewal, after which everyone moves to the Enterprise seat.